Claude for Legal's practice-area plugins span in-house, firm and academic legal work. Each plugin is built around two elements. One is a cold-start interview, which learns the user's playbook. The other is a practice profile stored as `CLAUDE.md`, which every skill reads from. The plugins are one part of the anthropics/claude-for-legal repository, alongside managed-agent cookbooks, MCP connectors and named agents.